**Q: Can our admin just create the Linked billing app and then hand the rest of the configuration to me? I don't have Admin.**

That split won't work. Setting up an OAuth app for Linked billing, the Claude API beta that lets customers pay for Claude usage through their own organization, calls for the Admin role at each step, not only at creation. The role has to be held in your own Claude organization, the one that owns the app.

So creating the app in the Claude Console, configuring client authentication, choosing the operator service account, and picking the default workspace all need an Admin. Either get the Admin role yourself or have an existing Admin carry out the whole setup.